A startup founder is estimating what a new feature will cost. His prototype takes one user request and returns four differently styled drafts, and he has been counting that as a single model call. The waits and the bill are both larger than he planned.

His prototype uses the orchestrator-workers pattern from the Claude Cookbook's Python recipe of December 19, 2024, where a central LLM plans the subtasks and worker LLMs carry them out. That design takes N+1 LLM calls: one for the orchestrator and one for each of the N workers. Four drafts therefore mean five calls per request. The recipe lists this under cost and latency as a limitation of the pattern. Because the orchestrator decides at runtime which subtasks to create, the founder should budget each request as the number of workers plus one.